**I set up some connectors on my claude.ai account. I assumed they only work in DMs with Claude and are useless in Slack channels. Right?**

Not quite. In a Slack channel, Claude Tag normally acts with its own service accounts, provisioned by an admin, and with the connections the admin set for that channel. It can also use the connectors on your claude.ai account there, under two conditions. The request has to be your own, and you have to allow it first. Until you allow it, Claude Tag doesn't use your connectors in the channel, and allowing it covers your requests, not those of other people who tag `@Claude` in the same channel.